The orchestrator, the model that delegates work in Claude Managed Agents multiagent orchestration, had little effect on quality in Anthropic's internal defect-search benchmark once Claude Sonnet 5.5 filled the subagent role. With each orchestrator at `high` effort, Claude Fable 5.2 reached mean F1 0.833 for $165 USD per run, Claude Opus 5.5 reached 0.831 for $139 USD, and Claude Fable 5.1 reached 0.825 for $172 USD. Choosing Claude Fable 5.2 over Claude Opus 5.5 added 19% in cost for 0.2 points, and the 95% interval on that difference includes zero.